**Where to send a request for cited answers**

*First week with Claude. Is there a separate citations URL I call after I get an answer, to look up the sources?*

No second call is involved. Citations, the Claude feature that returns the document passages supporting each claim, are part of the Messages API, and the applicable endpoint is `/v1/messages`. You turn them on per document inside an ordinary Messages request, and the cited passages come back in that response's text blocks. With the Python SDK:

```python
client = anthropic.Anthropic()

response = client.messages.create(
    model="claude-opus-5-6",
    max_tokens=1024,
    messages=[
        {
            "role": "user",
            "content": [
                {
                    "type": "document",
                    "source": {
                        "type": "text",
                        "media_type": "text/plain",
                        "data": "The library opens at nine. It closes at six.",
                    },
                    "title": "Library Hours",
                    "citations": {"enabled": True},
                },
                {"type": "text", "text": "When does the library close?"},
            ],
        }
    ],
)
print(response)
```